Debugging an alert often takes both the code and the live data. A solutions architect at a healthcare vendor is stuck on how an AI teammate in Slack could help when the live data holds patient information.

Anthropic's September 14, 2026 article described Insight Health's answer: two agents with deliberately different access in its high-volume production alerts channel. Claude Tag (beta), Claude as a Slack teammate, saw the codebase and Linear, so it knew code patterns and ticket history. Zeus, which Insight Health built on the Claude Agent SDK, ran on the company's Claude API organization covered by a Business Associate Agreement (BAA). That let Zeus query production data, and it masked protected health information (PHI) before the data reached Slack. Claude Tag itself wasn't yet covered by Anthropic's BAA at that date.